**Planning memo: moving to a release with dynamic workflows while keeping the old release usable**

**Goal.** Our self-hosted Claude Managed Agents database must remain able to start an older release for now.

**Risk.** Dynamic workflows (beta) let an agent write a script that starts many agents, executed as a workflow run. After the first run, successful or failed, releases older than the feature can't start on the database. The way back is a backup taken before that run, at the cost of later changes. To avoid a first run, we turn dynamic workflows off.

**People.** Teammates who need self-hosted Claude Managed Agents sign in to the Claude Console and switch to our organization, which already has access. Without such an organization, access is requested from the Anthropic account team.

**Order of work.** A server with the feature off refuses to start a session with an agent that still has workflows, so agent changes come first.

1. Find every agent whose multiagent type is `multiagent_20261001`. Its owner disables workflows in the agent's workflow settings.
2. Creators of scheduled deployments and clients that use an earlier version of such an agent move them to the new version.
3. Add the switch to the YAML settings file, not to `.env`, and apply the change:

   ```yaml
   workflows:
     enabled: false
   ```

**Acceptance test.** Attempt to create an agent with this multiagent configuration:

```json
{ "type": "multiagent_20261001", "workflows": { "type": "enabled" } }
```

The work is accepted when the server answers with a `400` error containing `this server runs no workflows`.